Python code that sets a 10000-token thinking budget and wants reasoning after each tool result needs more than the `thinking` and `tools` arguments. Manual extended thinking interleaves with tool calls only when the Claude API request carries the `interleaved-thinking-2025-05-14` beta header, which is deprecated on Claude Sonnet 4.6 but works. The Anthropic Python SDK sends it through the `betas` list of `client.beta.messages.create`.

```python
import anthropic

database_tool = {
    "name": "database_query",
    "description": "Query the product database.",
    "input_schema": {
        "type": "object",
        "properties": {
            "query": {"type": "string", "description": "The database query."}
        },
        "required": ["query"],
    },
}

client = anthropic.Anthropic()
response = client.beta.messages.create(
    model="claude-sonnet-4-6",
    max_tokens=16000,
    betas=["interleaved-thinking-2025-05-14"],
    thinking={"type": "enabled", "budget_tokens": 10000},
    tools=[database_tool],
    messages=[{"role": "user", "content": "Which product is the cheapest?"}],
)
```